Kenji's invoice editor asks "Delete this line?" with the browser's built-in confirmation box. Inside Claude no line ever gets deleted, the print button is dead, and clicking the PDF link saves nothing.

All three symptoms come from the sandbox that applies to a website embedded in an MCP App, where the site runs in an `<iframe>` inside the app's view in Claude. There, `confirm()` returns `false`, so Kenji's code acts as though the user declined every time. The calls `alert()`, `prompt()` and `print()` have no effect. A link to a file doesn't download the file.

Kenji should build his dialogs into the page itself: a confirmation panel made of his own HTML with its own buttons, and in-page messages and input fields in place of `alert()` and `prompt()`. He can't count on `print()` or file links in the embedded editor.